Marisol illustrates children's books in gouache, and her studio group has split into two camps: some members generate reference images all day, and others refuse to discuss AI at all. She does not want another tutorial on clever prompts. She wants a way to think through whether any of this belongs in her practice.

Claude Academy offers a course for her situation, called "AI Fluency for Creative Work." It gives creators analytical tools for making informed, intentional decisions about AI use in their creative practice. Marisol would begin the course from a position of no AI use, pick up the tools stage by stage, and apply each one to her own illustration work. From that analysis she determines whether to use AI and, if so, how.